During a release review, Amara, a security engineer, raises a worry about her company's Claude apps gateway: could someone push a different container image under the same label that is already running, without anyone noticing?

The gateway's AWS Terraform module, found in `examples/gateway/aws/terraform` of anthropics/claude-code, prevents this. It stores images in an ECR repository, AWS's container registry, whose tags are immutable and scanned on push. A deployed tag can never be silently re-pointed at different bytes, so a changed image needs a new tag and a matching bump of the `image_tag` variable.

For production, the module's README advises a further step for Amara's team to take: restrict push rights on the repository to the CI or image-promotion pipeline rather than leaving them with operator credentials.